An operations manager at a logistics firm has used an AI assistant alone for months, with her own accounts connected. Now her whole dispatch team will share Claude in one channel, and she wonders whose logins it is supposed to use.

In Claude Tag, it uses none of theirs. Anthropic describes Claude Tag as a "multiplayer" AI experience: Claude sits in a shared channel with many people at once and draws on tools and context that belong to the workspace rather than to any individual. To make that work, Claude gets its own accounts for those tools. An admin sets them up, and they are tied to the workspace. Anthropic calls this access model agent identity. Its effect is to move permissions from per-user to per-channel, so the manager's next step is to ask her admin to set up Claude's accounts.